**Q: If someone on my team runs `/competitive-brief` and passes me the result later, how would I know whether the competitor information is old?**

The date should be in the brief. The competitive-brief skill in Anthropic's marketing plugin tells Claude to note the date of the research so that the user knows how fresh the data is. The same output instructions have Claude present the full competitive brief with clear formatting. The brief is a structured comparison of competitors' positioning, messaging, content strategy and market presence, researched through web search, so the noted date tells a reader when that research was carried out.